A product manager knows exactly what he needs: "I need a dashboard that tracks customer feedback themes and shows which ones appear most often." He cannot say how the data should be structured, and the last prototype he got looked too rough to show anyone.

Anthropic's case study on Base44, an app-building platform for non-coders, describes these as two separate gaps. The first was that most app-building tools required users to think like developers, while people describe what they want to accomplish rather than how to architect it. The second was design. With traditional approaches the backend might work, but interfaces looked raw and unfinished, and teams still needed developers or designers to make prototypes production-ready.

Base44 needed an AI that could bridge both gaps, understanding intent from natural language and producing apps that worked and looked professional from the start.